A freelance developer building a chatbot for a garden-supply shop has written several sample questions with the database queries that answer them. She isn't sure where in the prompt those samples belong.

This is few-shot prompting, supplying input-output pairs, and the Claude Cookbook guide "Text to SQL with Claude" (September 23, 2024) shows the placement in Python for the Claude API with `claude-sonnet-5-5`. Its `generate_prompt_with_examples(schema, query)` function puts the pairs inside `<examples>` tags, after the `<schema>` block and before the `<query>` block. It still asks for only the SQL in `<sql>` tags. Here it is with one of the guide's three pairs:

```python
def generate_prompt_with_examples(schema, query):
    examples = """
    User: Who is the oldest employee?
    SQL: SELECT name, age FROM employees ORDER BY age DESC LIMIT 1;
    """
    return f"""
    You are an AI assistant that converts natural language queries into SQL.
    Given the following SQL database schema:
    <schema>
    {schema}
    </schema>
    Here are some examples of natural language queries and their corresponding SQL:
    <examples>
    {examples}
    </examples>
    Now, convert the following natural language query into SQL:
    <query>
    {query}
    </query>
    Provide only the SQL query in your response, enclosed within <sql> tags.
    """
```

She replaces the `examples` string with her shop's pairs.